**Activity that counts as updating a Claude project**

Creating a chat inside a project counts as an update to that project, and so does changing its knowledge base. This matters to organizations on the Claude Enterprise plan that limit how long project data is stored, because the clock toward deletion is measured from the latest update. The rule is how custom data retention controls apply their basis of last observed activity to projects.